**Using Claude skills through the API**

Developers who work with Claude through the API have their own route to skills, the repeatable workflows that Claude can be taught. Whereas Claude apps users enable skills in Settings and Claude Code users install them or check them into a repository, the Claude Developer Platform offers an endpoint. As of Anthropic's December 18, 2025 announcement, its path is:

```
/v1/skills
```